Two internal coding agents at a ticketing company have gone untouched for a while. One fixes small bugs on Claude Sonnet 4.6, the other tackles harder issues on Claude Fable 5. Their maintainer wants evidence that moving each up one version is worth a test.

Anthropic measured both upgrades on its SWE-bench Pro subset, where an agent works alone on one written task and tests check the result. At default effort:

- Claude Sonnet 4.6 to Claude Sonnet 5 gained 5 points and cost 16% less per solved task.
- Claude Fable 5 to Claude Fable 5.1 scored about the same and cost 43% less per solved task.

These subset scores aren't comparable to the public leaderboard, and the size of a saving depends on the work. The maintainer follows each model's migration guide, then compares score and cost per completed task on the company's own issues.